A contractor named Priya finished her three-month engagement at a logistics company on Friday, and Tomás, who looks after the company's Anthropic organization, wants her taken out of the workspace that the routing team uses. He would rather do it from a script than by hand, because contractors come and go every few weeks.

The Claude API has an endpoint for this job, called Delete Workspace Member, which sits among the beta organization endpoints. It removes one user from one workspace. Tomás sends an HTTP DELETE request whose path names both the workspace and the person:

```
DELETE /v1/organizations/workspaces/{workspace_id}/members/{user_id}
```

He replaces `{workspace_id}` with the ID of the routing team's workspace and `{user_id}` with Priya's user ID, and sends the request to `https://api.anthropic.com`. A successful call answers with an object whose `type` is `"workspace_member_deleted"`.